A lone data engineer at a small agricultural cooperative has been asked to let staff question the harvest records through an AI assistant. He hesitates, expecting that he would first have to spend weeks building a descriptive layer over the tables in the cooperative's MotherDuck warehouse.

The listing for the MotherDuck integration in the Claude marketplace speaks to that worry directly. It states that the integration "Works with real-world data without requiring semantic models or pre-configuration." By the listing's account, then, neither a semantic model nor advance configuration is a prerequisite, and the preparation he dreaded is not a condition of starting. The integration connects AI assistants to a MotherDuck data warehouse, and his first step is to use the "Add to Claude" link on the listing.